The requests in a pen-pal app for language learners are assembled inside a vendored chat library that nobody wants to fork. The team has decided to run its Claude calls on US infrastructure, but adding a field to each call means editing that library.

No edit is required. With the Messages API there are two ways to control inference geo, meaning the place where the model runs: send `inference_geo` with every request, or set a default for the whole workspace. The team picks the second and sets `default_inference_geo` to `"us"` in the Claude Console, leaving the library untouched. US-only inference costs 1.1x the standard rate on Claude 4.6 and later models.

One exception applies. On Claude Models on Google Cloud (Anthropic managed), a workspace's inference geo settings cannot be configured, so that route is closed there.